**Message thread or prompt caching: which one do I pick?**

*I only have time for one latency project on our Claude API agent. Threads and caching sound like the same idea with two names.*

They remove different work. Prompt caching spares the model from re-reading the prefix, meaning the unchanged opening part of the prompt. A message thread spares your client from re-sending the conversation: each call after the first carries only its new messages. A thread caches nothing, and the model still reads the whole conversation, so it is no substitute for caching. Treat the thread as something layered on top, and when you time it, keep caching switched on in both versions you compare.